Zero cache reads next to a large cache creation count show a miss but not its cause. An example Claude API response has `"input_tokens": 42`, `"cache_read_input_tokens": 0` and `"cache_creation_input_tokens": 41850` in its `usage` object. With cache diagnostics enabled, the same message carries the explanation, a changed system prompt, in a field at the top level alongside `usage`:

```json
"diagnostics": {"cache_miss_reason": {"type": "system_changed", "cache_missed_input_tokens": 41850}}
```

That top-level field is named `diagnostics`.